A QA tester named Gareth writes raw HTTP calls by hand to exercise a Model Context Protocol (MCP) server. His requests carry a JSON body but say nothing in the headers about which edition of the protocol they speak, and the server turns them away.

The server is following SEP-2575, an MCP proposal created on 2025-06-18. Under it, the HTTP transport MUST pass the protocol version in a header, and that header is mandatory:

```http
MCP-Protocol-Version: 2025-06-18
```

It tells the server which MCP specification version the client uses for that specific request, so Gareth adds it to every call, not only the first. Servers should reject requests whose version is missing or unsupported. The header must also match the version in the request's `_meta` field. SEP-2575 is Final and preserved as a historical record, and the current MCP specification is authoritative.